**Which data does a customer-held EFS key protect?**

Only data written after the key takes effect. On Claude Platform, a company that runs Enterprise Frontier Safeguards (EFS) for a customer with their own storage bucket can also let that customer hold an encryption key, but nothing requires it. Suppose the key is added after the customer's traffic has already been running: the earlier data stays outside its protection. The bucket's key is a different key, and the optional one described here is the customer's key, which the platform registers with Anthropic.